Claude Fable 5.1 (`claude-fable-5-1`) is the previous Fable release. It is still served and can be selected by its ID. Pricing is $10 input and $50 output per MTok (million tokens), with cache reads on this model at $0.25/MTok, or 0.025x the input price, and batch at $5 / $25. The context window is 1M tokens by default and maximum output is 128K. New work should prefer `claude-fable-5-2`.